**`--capacity` above one or a `checkout` hook**

A `--capacity` above one, or a `checkout` hook, changes where a multi-repository session starts on a Claude Code self-hosted runner. The session begins in a per-session directory that contains the checkouts. As a result, no repository's `.claude/settings.json` takes effect as project settings and no repository's `.mcp.json` loads. In a hook command, `$CLAUDE_PROJECT_DIR` is that per-session directory, not a checkout. Self-hosted environments run cloud sessions on your own infrastructure and are in public beta on Team and Enterprise plans.